**What do I send to find out which prompts an MCP server has? Can I fetch them in pages?**

Send a `prompts/list` request, which is a JSON-RPC 2.0 message. In the Model Context Protocol (MCP), this operation retrieves the server's available prompt templates, and it supports both pagination and caching. For pagination, the request `params` take an optional `cursor`:

```json
{
  "jsonrpc": "2.0",
  "id": 1,
  "method": "prompts/list",
  "params": {
    "cursor": "optional-cursor-value"
  }
}
```

The string `"optional-cursor-value"` is a placeholder. This example omits the `_meta` request metadata for brevity, but in MCP specification version 2026-07-28 every request MUST include the required `_meta` fields. In that version, the example response returns the templates in a `prompts` array along with a `nextCursor` value for the next page.